A bedtime story app built on Claude is graded on whether each story fits the requested age, on a judge model's opinion of its charm, and on wordiness, where less is an improvement. Its developer wants the eval report to treat each score correctly. In the hill-climbing workflow of the Claude API skill (`/claude-api hillclimb`), the `metrics` list in the state file `_state.json` declares them. Every entry has an `id` and a `kind` such as `binary`, `judge` or `float`, and may add `label` or `better`:

```json
"metrics": [
  {"id": "pass",      "kind": "binary", "label": "Pass"},
  {"id": "quality",   "kind": "judge"},
  {"id": "verbosity", "kind": "float",  "better": "lower"}
]
```

Without `metrics`, the report infers them from the union of grade keys in the results. Order matters: the first `binary` metric, or else `metrics[0]`, becomes the report's headline.